**Q: After I sign in to our gateway with a device code, Claude Desktop shows my computer's login name. Shouldn't it show my work account?**

It can show the account's email on a recent enough version. Claude Desktop v1.37937.0, released 2026-08-25, changed gateway device-code sign-in on third-party (3P) deployments to display the email of the signed-in account in place of the computer's login name. The email appears when the gateway returns one, so the gateway has a part in this too. If you still see the login name, check two things: that your app is v1.37937.0 or later, and that your organization's gateway returns an email for the account.